**Scanning all document text in an Inference hooks transcript**

A policy that reads only attachments can overlook document content in the conversations that Inference hooks (Claude Enterprise only) send to your AI security server. The words of a document may arrive as an attachment's extracted text, as ordinary message text, or as tool output. When Claude is handed just a path to the file, nothing of its text appears beyond what tools return from it. Full coverage of the document text that is sent means inspecting `text` blocks, `tool_result` blocks, and `attachment` blocks alike.